# Design note: growing a Claude API agent from one tool to several

This note covers a calendar agent built on the Anthropic Python SDK with `claude-opus-5-6`. It runs a hand-written agentic loop, which executes requested tools and returns their results until `stop_reason` stops being `"tool_use"`.

**Declaring capabilities.** Every tool is a definition in the request's `tools` array, made of `name`, `description` and `input_schema`. We add `list_calendar_events`, which takes a required `date` string in `date` format, beside `create_calendar_event`. Claude can then look at what is already booked and create an event that steers clear of it.

**Routing.** One function, `run_tool(name, tool_input)`, receives the name and input from a `tool_use` block and has a branch per tool. Its last line is `return {"error": f"Unknown tool: {name}"}`, which covers names that match no branch.

**Parallel calls.** A response might hold more than one `tool_use` block when the calls are independent, so the loop walks all of `response.content` and does not stop at the first match.

**Returning results.** Every call gets its own `tool_result` block, and all blocks for a response go back in the same user message. The loop body starts with an empty list, fills it, records both turns and asks again:

```python
tool_results = []
for block in response.content:
    if block.type == "tool_use":
        result = run_tool(block.name, block.input)
        tool_results.append(
            {
                "type": "tool_result",
                "tool_use_id": block.id,
                "content": json.dumps(result),
            }
        )

messages.append({"role": "assistant", "content": response.content})
messages.append({"role": "user", "content": tool_results})

response = client.messages.create(
    model="claude-opus-5-6",
    max_tokens=1024,
    tools=tools,
    messages=messages,
)
```

The body names no specific tool, so another capability means one more definition in `tools` and one more branch in `run_tool`.